Military and veteran families who want help finding and accessing resources can add a connector to Claude that was made for that purpose. It gives Claude a reviewed list of programs serving such families. The connector appears in the Claude marketplace under the name Military and Veteran Family Assistant.